**Timeline: From Finished Review to Signature Envelope in claude-for-legal**

Once a vendor contract has been reviewed, the vendor-agreement-review skill in Anthropic's commercial-legal plugin (claude-for-legal repository) sets out these stages for Claude. Two of them depend on MCP connections, the connectors that link Claude to outside tools.

**After the review, if a CLM (contract lifecycle management) MCP is connected.** Claude is told to check whether the counterparty already has agreements with the company, which may inform negotiating posture. It pulls the workflow template for this agreement type and offers to create the CLM record with the review memo attached and approvers pre-routed.

**When the agreement is ready to sign, if the DocuSign MCP is connected.** Ready means all greens (🟢) or all issues accepted. Claude offers to generate the envelope and route it to signers in the order given by the escalation matrix in the plugin's CLAUDE.md. Nothing goes out for signature without explicit instruction, because "ready to sign" is the lawyer's call.

**Before the envelope is generated or routed for countersignature.** Claude reads `## Who's using this` in that CLAUDE.md. If the Role is Non-lawyer, it warns that signing binds the company to the whole agreement and asks whether an attorney has reviewed it.

**If the answer is no.** Claude produces a 1-page brief for the attorney: counterparty, contract value, the issues found and how they resolved, any risk the lawyer accepted, and what to ask before the envelope goes out. To find a lawyer, the user is pointed to a professional regulator's referral service: the state bar in the US, the SRA/Bar Standards Board in England & Wales, the Law Society in Scotland, NI, Ireland, Canada or Australia, or the local equivalent.

**Passing the gate.** Only an explicit yes lets the process continue.